**Q: Prompt of exactly 100K tokens on Claude Haiku 5.5: cheap tier or expensive tier?**

The cheap one. Claude Haiku 5.5 has two price tiers, and the boundary value belongs to the lower tier. Prices are input / output per MTok (million tokens):

| Prompt size | Price per MTok |
|---|---|
| 100K tokens or fewer | $0.10 / $0.50 |
| Above 100K tokens | $0.50 / $2.50 |

Both rates in the upper tier are five times those in the lower one, and it is the prompt's size that selects the tier. When you work this close to the line, measure prompts in Claude Haiku 5.5's own tokens, because its newer tokenizer counts the same text as about 30% more tokens.